**Q: Is there a slash command for decks in Claude Desktop for Claude for Government? I assumed it only works on the home screen.**

There are two commands, `/design` and `/slides`. Type one in the message box, follow it with what you want, and send the message:

```
/slides a short deck introducing our new onboarding process
```

The home screen's message box accepts them, and in Claude Desktop 7.37095.0 or later they also work in an open chat, an open task, or a project's page. To reach a project's page, go to **Projects** and click the project's card. You see only the commands for the types your administrators turned on. Design and Slides are in beta and need at least Claude Desktop 6.6395.0.